**I pushed `forceLoginGatewayUrl` through server-managed settings and Claude Code acts as if it isn't there. I assumed any managed channel would do?**

Not for this key. Claude Code ignores `forceLoginGatewayUrl`, the address that the `/login` Cloud gateway screen connects to, when it arrives through server-managed settings. It also ignores the key in the Windows HKCU registry.

The value has to come from a managed source that lives on the machine: `managed-settings.json`, the macOS plist, the Windows HKLM registry, or a policy helper.

There is one fallback. If the machine has none of those managed sources, Claude Code v2.1.295 or later also picks the key up from user settings, meaning `~/.claude/settings.json`. That fallback applies only when no such managed source exists.